**Decision Guide: Is This Above-Level Extension Real?**

The social studies reference of Anthropic's `k12-lesson-differentiation` skill, which tiers a lesson into below, at and above grade-level versions, gives Claude a quality test for extensions offered to above-level students. These steps apply it.

**Step 1. Ask the governing question.** Every extension must answer: "what new disciplinary thinking does this require that the at-level student isn't already doing?"

**Step 2. Look for grounds to reject.** The extension fails if it merely supplies more sources covering the same argument, if it is only a notation or vocabulary swap, or if it is a restatement.

**Step 3. Match it to at least one of four types.**

- *New cognitive operation.* Where the at-level student sources or describes, the above-level student corroborates, evaluates or constructs an argument. This is a Bloom / Webb DOK (Depth of Knowledge) shift.
- *Historiographic or disciplinary insight.* The task surfaces a scholarly debate, interpretive tension or methodological question, asking "how do we know" and not just "what happened."
- *Forward-standard preview.* The task draws a real analytical demand from the forward-progression standard, not just its vocabulary.
- *Open generative task.* The student produces something new, such as a historical argument, counterargument, civic proposal or map with a claim.

**Step 4. Confirm that the shared core is intact.** Rule R6 permits the extension or reflection prompt to differ between tiers, along with the reading complexity of the text, the worksheet scaffolds and optional teacher supports during conferring. The essential question and the historical, geographic or civic phenomenon under study should remain the same. So should the type of disciplinary thinking, which is never to be downgraded for below-level students.